Once someone archives an MCP tunnel in Claude Enterprise, the action can't be undone. If your tunnel client is still configured for that tunnel, start over by creating a new one through the Helm or Docker Compose setup. A different remedy applies when your organization's plan or compliance configuration doesn't permit tunnels: that goes to your Anthropic account team. Both situations show up in the tunnel client's log as `invalid credential`, so determine which one you're in before acting.